**Do server-side history tools avoid cache restarts entirely?**

*I heard context editing and compaction on the Claude API are "cache-safe." So zero restarts?*

Fewer, not zero. Context editing clears older content on the server and restarts the prompt cache at the moments it clears. Server-side compaction summarizes history and restarts the cache at the moments it summarizes. Neither restarts it on the turns in between. Client-side trimming on every turn, by contrast, restarts the cache every turn. So when a long conversation must shrink, these two confine the penalty to occasional events. With context editing, clear enough at once to make each restart worth it, and check recall on your eval, since the model now sees less of the earlier conversation.